**Is there a ready-made Claude command for trading comps, and where does it live?**

Yes. Anthropic's GitHub repository anthropics/financial-services includes a slash command called `/comps`. It belongs to the financial-analysis vertical plugin and is defined in the file `plugins/vertical-plugins/financial-analysis/commands/comps.md`. Its stated purpose is to build an institutional-grade comparable company analysis ("comps") with operating metrics, valuation multiples and statistical benchmarking. The command takes one argument, a company name or ticker, as its front matter shows:

```
description: Build a comparable company analysis with trading multiples
argument-hint: "[company name or ticker]"
```

The repository says its agents draft analyst work product for review by a qualified professional and that nothing in it constitutes investment advice.